**Q: I went looking on platform.claude.com for a structured class on Claude development and assumed none exists. Do I need a third-party tutorial?**

No. Courses exist, but they are hosted at a different address: https://academy.claude.com/courses. They consist of step-by-step lessons on building with Claude, which is the structured format you were searching for.

The Claude Platform documentation lists Courses as one of its five learning resources, next to the Quickstarts, the Claude Cookbook, the use case guides and the Glossary. The domain is the detail to remember, because the courses are on academy.claude.com while the Cookbook, the use case guides and the Glossary are on platform.claude.com.